**Q: I want to pre-approve a short list of shell commands for our whole Claude for Government organization. Where's the allowlist?**

For Chat and Cowork in Claude Desktop, there isn't one. Administrators can turn the built-in **Web search**, **Web fetch**, and **Shell commands** tools on or off, or require approval for them, but they cannot allowlist individual commands within those tools.

For Code sessions, the **Claude Code** section of the Config page has no list of allowed commands either. Permission rules in a Claude Code managed-settings file on the device can allow individual commands. Those rules apply in Code sessions only where your organization's Claude Code settings don't reach them. Where the organization's settings do reach a session, Claude Code uses them instead of those permission rules.